**Finding which Zoom classic scope goes with which API**

A developer building a Zoom integration needs to know which OAuth permission corresponds to a given API call. The Zoom plugin for Claude answers this with a scope-to-API map drawn from Zoom's developer docs, organized under headings such as ZoomVirtualAgent, ZoomCommerce, Zoom Video Management and Zoom User. That map is the file `skills/oauth/references/classic-scopes.md`, found inside `partner-built/zoom-plugin` in the GitHub repository `anthropics/knowledge-work-plugins`.